Sending a message counted as activity for a chat or Cowork task in third-party (3P) deployments after Claude Desktop v6.28899.2 arrived on 2026-11-19, but several other actions stopped counting. Pinning, renaming and moving to a project no longer did, and toggling a tool or connector no longer bought an idle session another period. The new rule governed Free up space along with the retention keys `coworkSessionRetentionDays` and `chatSessionRetentionDays`.